**Q: We have a Claude Tag bundle rule that blocks requests when a header has a certain value. I turned on redaction for that header in our self-hosted Agent Proxy, and now the requests go through. What broke?**

The redaction and the rule conflict. With Claude Code's self-hosted Agent Proxy, a Claude Tag bundle rule that blocks requests by comparing a value stops matching once that value is redacted. Redaction keeps the value out of the check, the request description the proxy sends to Anthropic before forwarding, while the forwarded request keeps its real value.

Before you redact a header or query value, look through your bundle's blocking rules for any that compare it. You can't rely on such a rule to block requests while the value is redacted.